A freelance bookkeeper asks Claude for a client's balances export. Claude searches for the new report by name and finds nothing. Should she simply wait a few minutes?

Under the tres-report-create skill in the TRES Finance plugin for Claude Code, an empty `results` from the lookup by name means a silent failure, not "in progress". Claude must not report success. Instead, the skill has Claude re-check the trigger: params must be passed as GraphQL variables rather than inline literals, the variables must be named exactly `exportName`, `exportFormat`, `currency`, `outputFormat` and `timestamp_*`, and their types must be correct. Claude then re-triggers once. If the lookup still returns no row, Claude stops and tells the bookkeeper that the report failed silently and could not be created, rather than looping forever. Only a confirmed row leads on to polling.